A chief information officer at a telecom company has three firms on her list for a Claude project and wants one distinguishing detail for each before scheduling calls. All three sit in the Preferred tier of the Claude Service partners directory, and each describes itself there.

Bounteous calls itself a global AI services firm with more than 5,000 team members worldwide. CI&T cites 30+ years of navigating change, 8,000+ employees, 25+ countries and 100+ major companies served. Entelect gives no such figures in its entry and instead describes its work: it helps CIOs and technology leaders who need accelerated software delivery establish the strategy, governance and implementation of AI applied engineering within their teams.

If scale is her first concern, the Bounteous and CI&T numbers can be compared directly. If she wants her own engineers to change how they work, Entelect's description addresses that.